**Q: I keep seeing Cotality mentioned as something you can add to Claude. What is it, exactly?**

Cotality has an MCP server listed in the Claude marketplace. The listing's one-line description is "Access Cotality's property and location intelligence," and it carries an "Add to Claude" button. In practical terms, the server exposes a set of Cotality tools that Claude can call, so property and location data from Cotality becomes available within a Claude conversation. Cotality's listing describes the offering as property data and analytics, and its tools cover subjects such as property lookup, hazard risk, home price indexes and property value. Access goes through Cotality's support or sales team.